The **Dreams API** of the Claude API is in research preview. Its request and response shapes are volatile, and they may change without the deprecation period that applies to stable endpoints. The API manages dreams, which are asynchronous jobs that read a memory store and past sessions and then write a reorganized version of that store. The status covers the `BetaDream` object and endpoints such as `POST /v1/dreams/{dream_id}/archive`.